**Claude account sign-in versus third-party platforms in Claude for M365**

A Claude account sign-in connects the Claude Office add-ins directly to Anthropic, unless the user signs in to an organization that manages the add-ins from the Enterprise Admin Console. A third-party platform connection (Amazon Bedrock, Google Cloud Vertex AI, Microsoft Foundry or an LLM gateway) sends inference requests to the organization's infrastructure instead, and the IT team controls how that traffic is routed and logged. Some features work differently or are unavailable on third-party platforms, and those same differences apply to members of an organization that manages the add-in from the Enterprise Admin Console.